**Q: Our firm handles several clients' marks. How does the ip-legal clearance skill keep one matter's files apart from another's?**

It uses matter workspaces. In the `clearance` skill of the IP Counsel plugin (anthropics/claude-for-legal), these are off by default for in-house users, who get practice-level context instead. When they are enabled and no matter is active, the skill asks you to run `/ip-legal:matter-workspace switch <slug>` or say `practice-level`. With a matter active, it loads that matter's `matter.md` for matter-specific context and overrides, and it writes outputs to the matter's folder:

```
~/.claude/plugins/config/claude-for-legal/ip-legal/matters/<matter-slug>/
```

Claude is also told never to read another matter's files unless `Cross-matter context` is `on`.